An online furniture shop lists its returns policy link in the support bot's system prompt and tells Claude to read it when customers ask about refunds. The page is public, but the fetch is refused.

The web fetch tool in the Claude Messages API accepts URLs only from certain parts of the conversation, and the system prompt is not among them. It also cannot fetch a URL found only in Claude's own output. Results from other server-side tools, such as code execution, the MCP connector or tool search, are not an allowed source either. The allowed sources are user messages, client-side tool results, and previous web search or web fetch results.

The fix is to include the link in a user message as well:

```json
{
  "role": "user",
  "content": "Can I return an assembled desk? Policy: https://example.com/returns"
}
```

The link can stay in the system prompt, since the copy in the user message is what makes it fetchable.